**Claude Academy and its connector**

Claude Academy is Anthropic's free learning site for Claude, found at academy.claude.com. It publishes four kinds of material: courses, lessons, tutorials, and use cases. The subjects include Claude itself, Claude Cowork, Claude Code, the Claude Developer Platform, and more.

The same material can be reached from inside Claude through the Claude Academy connector, which is listed in the claude.com marketplace. Its listing summarizes the purpose in one line: "Search, read, and work through Claude Academy courses and tutorials". A person who has added it can ask Claude to find a course on a topic, to list what is available for a given product, or to walk them through a tutorial.

How an item looks depends on the app. In apps that support it, the item appears as an interactive card, which the person reads in place with its images included. Picking a lesson on a course's card usually opens that lesson in the card as well. Apps without card support receive the item's text and its link instead.

Behind these requests, Claude works with 4 tools that the connector supplies: `search_academy`, `get_content`, `list_content`, and `show_content`. All 4 are read-only. The content that they reach is in English.

Further information about the connector is published at academy.claude.com/help/mcp.